**Unrequested opens in Claude Code's `diff` mod**

When the `diff` mod tries to open its pane without being asked, it first starts its own fetch of the changes. The pane opens only if that fetch succeeds, lists a file, and the person has not opened or closed the pane in the meantime. As a result it never lands on an empty state such as `No changes this session` or `Diff unavailable`. If it does not open, it asks again when that fetch ends, provided an edit or shell command landed during it, and otherwise at the next edit or shell command that lands.